**Does Claude have to search again for a tool it found three turns ago?**

No. The tool search tool in the Claude API reports each discovered tool as a `tool_reference` block, a pointer that the API expands into the tool's full definition before Claude sees it. That expansion applies across the whole conversation history, not only the latest turn. A tool such as `get_weather` discovered early on therefore remains available in later turns without a new search.

For this to work, keep the assistant's earlier content in the message history unchanged, including the `tool_search_tool_result` block holding the references, and keep sending the deferred tool definitions in the `tools` array. You never expand the references yourself.